Two developers at a travel agency disagree about how their Claude Code plugin should reach the backend. One feature looks up a booking with a token and gets a single answer, and the other shows agents a shared itinerary that changes while they watch.

The plugin-dev toolkit's reference on MCP (Model Context Protocol) server types, in anthropics/claude-plugins-official, supports a different choice for each feature. It recommends HTTP when integrating with REST APIs, when stateless interactions are needed, when using token-based auth, and for a simple request/response pattern. It recommends WebSocket when real-time updates are needed, when building collaborative features, when low latency is critical, and when bi-directional streaming is required. The booking lookup therefore gets `"type": "http"`, and the shared itinerary gets `"type": "ws"`.